Version 0.2.0 of the anthropic-java-aws module in the Anthropic Java SDK came out on 2026-04-09. Its one listed feature added the advisor tool to the module's API support, and the tool was added as a beta feature. The changelog placed the entry under the api scope and described it as "Add beta advisor tool."